Authentication history, a page in the Claude Console at `https://platform.claude.com/keys/workload-identity?tab=history`, supplies the detail that a failed Workload Identity Federation (WIF) exchange withholds. WIF lets a workload, such as one on Google Cloud, trade an identity token for a Claude API access token. On failure the caller gets an opaque `401` `authentication_error` whose message is `Authentication failed`. The reason for the denial appears on this page instead.